After a configuration change, the recipe generator in a meal-planning app stops responding. It runs on Claude Haiku 5.5 through the Claude API, and the logs show a 400 error of this form, with the requested level filled in:

```text
output_config.effort '{level}' is not supported when thinking is disabled on this model. Use effort 'high' or below, or enable thinking.
```

The message means that one request combined two settings that conflict: thinking turned off, and `output_config.effort` set to `xhigh` or `max`. Claude Opus 5 and Claude Sonnet 5.5 reject the same combination.

Two fixes exist. The developer can leave thinking off and lower `output_config.effort` to `high`. Or the developer can keep the higher effort and use adaptive thinking, which is what "enable thinking" means in the message: omit the `thinking` parameter or send `{"type": "adaptive"}`.